**A browser call that names no tab**

This call from Claude says nothing about where the typing should happen:

```json
{
  "type": "tool_use",
  "id": "toolu_01Ez4kLb1nQ2vXo8sJ9pWm3c",
  "name": "type",
  "toolset_name": "browser",
  "input": { "text": "install" }
}
```

An application's executor handles a missing tab identifier by acting on whichever tab is currently active. That default applies wherever `tab_id` is an optional parameter. It belongs to the Claude API's browser use tool, whose `browser_toolset_20260801` entry declares 31 members in total, each called with an `input` that holds exactly that member's defined parameters.